**Why a 2026-07-28-only client cannot reach the Java MCP server**

When a Model Context Protocol (MCP) client supports nothing but protocol version 2026-07-28, it has no way to connect to the Java weather server built in the MCP server tutorial. The mismatch comes from the version on the server side. That server is built on what the latest stable MCP Java SDK release supports, which is MCP protocol version 2025-11-25. Before pairing a client with the Java server, a developer checks that 2025-11-25 is among the client's supported versions, because those are the clients that can connect.